Back from two weeks of leave, a school administrator opens Outlook to a pile of unread messages, among them a very long thread about bus schedules. He wants help deciding what matters, catching up on the thread, and answering people without sounding like someone else.

Claude for Outlook, Anthropic's Claude add-in for the Outlook inbox and calendar, handles three jobs that match his list. Claude can triage unread mail, which means sorting it by what needs attention. It can summarize long threads, such as the one about buses. It can also draft replies. The matter of tone comes with a condition: Claude writes the replies in the user's own voice if the user lets Claude learn it. The administrator would need to allow that for drafts to sound like him.